**Claude Console and Claude Enterprise in the Usage and Cost Analytics API: a comparison**

The Usage and Cost Analytics API, which Anthropic offers in beta, treats Claude Console organizations and Claude Enterprise organizations almost identically. Both get token usage and cost, and both get them through the same endpoints. The difference between them lies in one of the dimensions used to filter and group results.

| Filter or group by | Claude Console | Claude Enterprise |
|---|---|---|
| Model | Yes | Yes |
| Workspace | Yes | Yes |
| User or service account behind the request | Yes | Yes |
| API key | Yes | No |

API key is the single dimension reserved for Claude Console. A Claude Enterprise organization can still break down its usage and cost by model, by workspace, or by the user or service account that made each request.

The shared endpoints arrived alongside a change to the older reports. When the beta was released on October 29, 2026, the Usage and Cost API became legacy, and so did the usage and cost report endpoints of the Claude Enterprise Analytics API. Every one of these legacy options is still supported. Organizations that want to move to the Usage and Cost Analytics API can follow the migration guidance in Anthropic's docs.